Ahead of harvest season, an orchard co-op is upgrading the Sonnet model behind its picking-crew planner, which runs on Amazon Bedrock's `bedrock-runtime` endpoint. Supervisors have asked for something more informative than a pulsing dot while a plan is worked out.

Thinking titles give them a brief streamed line stating what Claude is working on. Four Sonnet models have this beta feature on `bedrock-runtime`: Claude Sonnet 5.6, Sonnet 5.5, Sonnet 5 and Sonnet 4.6. Only Sonnet 4.6 falls under the endpoint's warning: it might answer the `thinking-display-titles-2026-12-01` header with a 400 error.

Moving to Sonnet 5.6, 5.5 or 5 avoids that warning. The planner streams its Messages API request, sends the header and sets `thinking.display` to `"titles"`. If some crews stay on Sonnet 4.6 and hit the 400 error, their requests should leave out the header and use a different display value.